**Refetching MCP lists on demand instead of on a timer**

When a cached Model Context Protocol (MCP) list expires, the client is not expected to start a background request. It waits until the list is actually needed, checks whether the copy is stale, and calls the server only in that case. Clients that still decide to poll SHOULD add jitter and backoff to their requests. This guidance concerns `ttlMs`, the time-to-live in milliseconds that SEP-2549 (created 2026-04-09, status Final, preserved as a historical record) defines, and which clients SHOULD NOT turn into a schedule for automatic refetches.